Most efforts to roll out a tool like Claude Code stall at the point where someone is curious but has not yet had a first success. A runnable example gets them across. So when a teammate asks "how did you do that?", the most useful reply from an experienced Claude Code user is the real prompt, ready to be tried on the teammate's own work. Among the three behaviors in the Claude Code champion kit, a guide for engineers promoting adoption, this one is called "be the person people ask".